**Review of a change plan for Claude organization plugins**

An admin at a Claude Team organization submitted four changes. The reviewer's comments follow each one.

**1. "Set the deployment plugin to Required today."**
Hold until its hooks are reviewed. Plugins marked "Required" or "Installed by default" also install in Claude Code for anyone signed in with their Claude account, and their hooks, sub-agents and MCP servers execute on that person's computer. With "Required," the user can't disable the plugin in Claude Code.

**2. "Ship `strictKnownMarketplaces` to laptops through MDM so Cowork users can't add outside marketplaces."**
This misses the target. An MDM policy or `managed-settings.json` file on a computer governs only Claude Code there. An Owner or Primary Owner should set this allow list (and the `blockedMarketplaces` block list, if wanted) in Organization settings. Claude then checks each marketplace added from a Git repository in Claude, Claude Desktop or Cowork, whether personal or organization-wide, and refuses what isn't permitted. Anthropic-built marketplaces are exempt.

**3. "Push the fix directly to the default branch of our GitHub marketplace and let it sync."**
That works only if "Sync automatically" is on and the repository's webhook is set up. With automatic sync on, merging a pull request into the default branch also triggers a sync. Otherwise, click "Update" on the marketplace in the "Marketplaces" tab of Organization settings > Plugins & skills. The fix is stored as a new version, and the older ones stay in the version history.

**4. "Retire the old plugin in our manual (ZIP upload) marketplace."**
Approved. Delete it under the "Inventory" tab in Organization settings > Plugins & skills.